**The hint `Set sandbox.failIfUnavailable=false to allow unsandboxed execution`**

`Set sandbox.failIfUnavailable=false to allow unsandboxed execution` is a hint that can appear in the card's details when a Claude Desktop SSH remote session fails because Claude Code requires a sandbox that isn't available on the host. Don't follow it, because it switches the sandbox requirement off. Address the cause instead: on a Linux host with `dependencies are missing`, check the host and install the sandbox dependencies, and replace a Windows host with a macOS or Linux one.